**The shared team clock in the Claude Cookbook latency recipe**

The shared team clock is how the Python recipe "Multi-agent teams under latency pressure and budgets" tells Claude how much time has elapsed, with nothing but the Messages API. One clock starts when the task starts. Before each API call for any agent, lead or helper, the code appends a short line such as `[elapsed 252s]` to the end of the newest user message. On the first turn that message is the task prompt, and on later turns it holds the tool results. All agents see the same running clock, and prompt caching is not broken.